Context editing and the memory tool, Anthropic's two capabilities for managing an agent's context, launched on September 29, 2025 in public beta. At launch they were available on the Claude Developer Platform natively, in Amazon Bedrock, and in Google Cloud's Vertex AI. Context editing clears stale tool calls and results from the context window, and the memory tool stores information in files outside it.